**Overriding a few Claude Code settings for one session**

To change some Claude Code settings for a single run while the rest stay as your `settings.json` files define them, provide only the keys that differ. Omitted keys fall back to their file-based values, and the ones you include win over matching keys for that session. List values mostly behave differently: they are merged with the existing lists. The flag that does this is `--settings`. It reads inline JSON or a JSON file, as in `claude --settings ./settings.json`, and a file is accepted only if it is a regular file no larger than 2 MiB.